**One team's new rule displaced the company's**

Marcus administers a GitHub organization and set a strict company-wide rule about who approves infrastructure changes. A team now plans to add its own, lighter rule in one repository, and he assumes the stricter of the two will win.

In Claude Approvals, that assumption is unsafe. A rule added to a repository's policy file can replace the rules of the organization policy, even stricter ones.

To keep an organization rule in force, Marcus sets this on the rule in the organization policy:

```yaml
nested: inherit
```

Order matters: he makes this change before the team adds its repository rule. Scope matters as well, because setting `inherit` affects every repository that the organization rule matches. He should look at which other repositories the rule matches before he edits it.